# Decision guide: matching a gesture to a computer toolset action

The computer toolset in the Claude API's beta Messages reference gives mouse and keyboard gestures separate action names, each with its own input type. Four questions separate `left_click`, `double_click`, `left_click_drag` and `hold_key`.

**Is it one click of the left button?** The action is `left_click`, and its input is `BetaComputerLeftClickInput`. It clicks the left mouse button at the (x, y) pixel coordinate given. If `coordinate` is omitted, the click lands wherever the cursor currently is.

**Is it a double-click?** The action is `double_click`, which appears in a `BetaComputerDoubleClickToolUseBlock` with a `BetaComputerDoubleClickInput`. It also uses the left button, and it follows the same rule about position: the specified (x, y) pixel coordinate when there is one, and the current cursor position when `coordinate` is left out.

**Does the cursor travel from one point to another as part of the click?** That gesture is `left_click_drag`, whose input is `BetaComputerLeftClickDragInput`. It involves two positions. The drag begins at `start_coordinate` and finishes at `coordinate`.

**Does a keyboard key need to stay down for a period of time?** The action is `hold_key`, with the input `BetaComputerHoldKeyInput`. It holds a key or key-combination down for a specified duration. Keys are written in the same syntax that the toolset's key-press action, `key`, uses.

The word `coordinate` has two roles across these actions. In `left_click` and `double_click` it marks where the click happens and can be omitted. In `left_click_drag` it marks the destination of the drag.